# Design note: the AWS files on an SSH host as a security boundary for Claude Code

When a Claude Desktop SSH remote session signs in to Amazon Bedrock with a profile on a Linux or macOS host (Claude Desktop 7.37095.0 or later), the host's AWS files control two things: which AWS account receives the Claude Code engine's requests, and which `credential_process` program runs outside the sandbox.

**What Claude Code blocks.** Claude's file-editing tools are blocked for everything under the files' folder, though not for the folders above it. Where Claude Code's sandbox runs, sandboxed shell commands can't write to `config` or `credentials`. That second protection shouldn't be relied on in a session that can write to their folder, such as one opened in the home directory. The block is Claude Code's own check, not a file permission: Claude can read the files, and other programs running as the user can change them.

**What the administrator adds.**
- Regular files, not links, in a folder of their own directly under the home directory, such as `~/.aws`, with no project files in it.
- Read and write access to the files and folder for the signing-in user only.
- An `allowedWorkspaceFolders` setting that keeps sessions from starting in the home directory itself.
- Credentials that expire, where possible.
- Access to Amazon Bedrock only, because Claude's `aws` commands on the host share the profile.

**Where `credential_process` lives.** Claude Code runs this program outside the sandbox, so the safest location is one the user can't write to. The minimum is a place that no other user can change and that lies outside the session's folder, every folder in `allowedWorkspaceFolders`, and the other places where the sandbox lets commands write.